**`plugin_ids_incomplete` in Claude Tag Bundle events**

`plugin_ids_incomplete` is a field of the Activity Feed event `ccr_agent_proxy_profile_updated`, which records Claude Tag Bundle changes. It is `true` when `plugin_ids_added` and `plugin_ids_removed` might leave some plugins out, as in these cases:

* A list was cut at 100 plugins.
* An entry removed from the Bundle wasn't a valid plugin ID.
* The organization uses a customer-managed encryption key or couldn't be checked for one. Both lists can then be empty.

The Claude Tag API is in beta and available to Claude Enterprise organizations only.